**Q: Evaluation file is written. What do I install to run it against my MCP server?**

Use the evaluation harness that Anthropic's mcp-builder skill provides, `scripts/evaluation.py`, which tests an MCP server against your evaluation file. Setup has two steps. The first is installing the dependencies from the requirements file:

```bash
pip install -r scripts/requirements.txt
```

Installing the two packages manually is the alternative:

```bash
pip install anthropic mcp
```

The second step is setting your API key in the `ANTHROPIC_API_KEY` environment variable, with your own key in place of the placeholder:

```bash
export ANTHROPIC_API_KEY=your_api_key_here
```